**`allowedProviders` in Claude Code managed settings**

`allowedProviders` is a key in Claude Code's managed settings, the policy configuration that an organization deploys to its developers' machines. Its value lists the services through which a managed machine may reach Claude, for example the Anthropic API, Amazon Bedrock, or an LLM gateway. The key requires Claude Code v2.1.285 or later. It works alongside two other keys, `forceLoginMethod` and `forceLoginOrgUUID`, which have a different job: they govern which account a session uses when it talks to Anthropic.